**Briefing: Anthropic's data analytics agent in Slack**

On August 13, 2026, Anthropic published "Self-service data analytics in Slack: how Anthropic deploys Claude Tag for ad-hoc questions," written by Clement Peng and Lily Zhao. The article sets out the five learnings that Anthropic's data team ranked as most important after a year of deploying a data analytics agent in Slack. They concern distribution, permissions, freshness and observability.

*Background.* The team had earlier reported getting Claude to answer data analytics questions with ~95% accuracy. It credited three primary artifacts: a governed semantic layer, a set of skill files encoding its analytical conventions, and an evaluation suite for measuring performance. That work centered on Claude Code, which is the primary development surface for Anthropic's data scientists and data engineers.

*What changed.* The Slack agent carries the same foundation to the rest of the company. It is built on Claude Tag, which was in public beta as of August 2026. Anyone at Anthropic can put a data question to it, and the answers rest on the same governed definitions that analysts use. In the team's experience, making an agent accurate and deploying it where non-analysts can use it "turned out to be quite different motions."

*Key design choice.* Skill files are markdown instructions that teach Claude how to do a task. The data team named one decision about them as its single most important architectural choice: treating them as served content that is refreshed continuously, instead of shipping them once and forgetting them. In practice, Claude Tag's runtime in this deployment mounts the `skills/` directory of the team's data repo and reads it again on every conversation. The agent reads those markdown files as it would any other project file.